**Worked example: reading a $1.25 budget from request to stop**

A developer using Claude Managed Agents (beta) through the Python SDK wants one session, meaning one agent instance within an environment, to spend about $1.25 at most. The request looks like this, given an existing `client`, `agent` and `environment`:

```python
session = client.beta.sessions.create(
    agent=agent.id,
    environment_id=environment.id,
    budget={
        "type": "limit",
        "max_list_cost": {"amount": "125", "currency": "USD"},
    },
)
```

Two of the budget values leave no choice. The `type` never varies from `limit`, and `USD` is currently the sole supported `currency`. The remaining value, `amount`, counts cents, so `"125"` is $1.25 USD. Reading `session.budget.max_list_cost.amount` from the response returns `125`.

Now suppose the session is running and its list cost, the total of its consumption priced at public list rates, stands at $1.24. That is under the cap, so the next model request goes out. Partway through, the total passes $1.25. The platform does not cut the request short, because budgets are enforced between model requests. The request completes, and the total settles slightly above $1.25.

No further model request follows. The session pauses, becomes idle, and reports `budget_reached` as its stop reason. A cost report for this session should therefore expect a final figure that may sit a fraction past the cap, and should not flag that small overage as a fault.